**`page` and `next_page` on List Telemetry Destination Workspaces**

`page` is the optional query parameter that moves through the results of List Telemetry Destination Workspaces, the Claude API endpoint for a telemetry destination's workspace list. It takes an opaque cursor, a string copied unchanged from the `next_page` field of a previous response. Leave `page` out to get the first page. On the last page, `next_page` is null.

```bash
curl -G https://api.anthropic.com/v1/organizations/telemetry_destinations/$DESTINATION_ID/workspaces \
    --data-urlencode "page=$NEXT_PAGE" \
    -H 'anthropic-version: 2026-10-21' \
    -H "Authorization: Bearer $ANTHROPIC_API_KEY"
```